# The `act` delegation chain in a self-hosted session token

Self-hosted environments, in public beta on Team and Enterprise plans, run Claude Code cloud sessions on infrastructure you operate. Each session receives a JSON Web Token (JWT) signed by Anthropic in `CLAUDE_CODE_SESSION_ACCESS_TOKEN`. The token's `act` claim is a nested object, an RFC 8693 delegation chain, that shows on whose behalf the session exists.

The chain starts with the user or service identity that created the session. It descends to the environment whose secret admitted the runner, and it finishes with whoever created that secret. Because the creator occupies the outermost level, a service reads `act.sub` to identify them without walking any nesting.

`act.sub` takes one of two forms. A session created by a person carries that person's Anthropic user ID as `user:<id>`. A session created by the organization's service identity carries `agent:<id>`.

Each additional `.act` moves one step further down:

| Path | Who it describes | Its `sub` |
| :- | :- | :- |
| `act.act` | The runner that spawned the session | `ccr:runner:<runner_id>` |
| `act.act.act` | The environment | `ccr:pool:<pool_id>` |
| `act.act.act.act` | The identity that created the environment secret the runner registered with | Last level of the chain |

The outer level also defines `act.attested_by`. That field is set aside for an attestation of the creating user from the upstream identity provider. Services should assume it will be missing, build no logic on it, and use `act.sub` as the identity key.